Two servers behind an auction house's lot-description agent stall on the same afternoon, each while loading the agent's saved notes. The developer assumes one repair will cover both, but the worker logs disagree.

Both are host-side mount errors for memory stores, which the SDK worker (Python, TypeScript or Go) places under `/mnt/memory` in Claude Managed Agents self-hosted sandboxes (beta). Each has its own fix.

- `something already exists at the memory store's path`: a killed worker left a directory behind. Remove the named directory, accepting that its unsynced edits are lost.
- `cannot create the memory store's folder`: the worker user can't create directories under `/mnt/memory`. Make the path writable:

```bash
mkdir -p /mnt/memory && chown <worker-user> /mnt/memory
```

Either error leaves the session `idle` with `requires_action` and no error event. After repairing each host, she sends `user.interrupt` so that the work is re-queued and the mount is retried.